From one growing season to the next, a greenhouse-management agent builds up knowledge about which crops did well in which bay. The grower's developer is drawing up a checklist for moving it from hosted Claude Managed Agents to a self-hosted server and wonders who keeps that saved knowledge in step with running sessions.

The knowledge lives in a memory store, and on a self-hosted server your own workers sync memory stores. The checklist needs a worker task: prepare each worker the same way you would for memory stores in self-hosted sandboxes. A second item belongs beside it. A self-hosted server starts empty and can't import resources from the hosted service, so the memory store has to be created again on the new server and its ID updated in the client.